**My script decides whether a Claude Enterprise custom role includes a product feature by searching the role's permission rows for that feature. It says "no" for a role whose members clearly use it. Bug?**

Probably a blanket grant. In the Admin API, an `organization` permission whose `action` is `capability_access_all` or `capability_access_all_ga` arrives as one row and is never expanded into individual features. Count that row as covering everything its variant describes (every product feature, or every stable one), whether or not another row names the feature.

Don't overcorrect, though. A blanket row never grants model access, the admin-panel permissions prefixed `permission_`, or `inference_hooks_inspection`.

```python
client = anthropic.Anthropic()

BLANKET = {"capability_access_all", "capability_access_all_ga"}

for permission in client.beta.organization.rbac_roles.permissions.list(
    "rbac_role_01CdEfGhIjKlMnOpQrStUv", limit=20
):
    if permission.action in BLANKET:
        print("blanket grant:", permission.action)
```